**How requests are routed in the Apify plugin**

A request about web scraping, automation or building an Actor (a serverless cloud program on Apify) has to reach the right skill or MCP tool. In the Apify plugin listed in the Claude marketplace, that choice is made according to the user's intent. The component that does the routing is the plugin's one agent, named `apify`.